# How Claude Code handles models an organization restricts

An organization can restrict a model in two places. An admin can disable it in the claude.ai admin console, or managed settings, the configuration the organization controls, can exclude it with an `availableModels` allowlist or a `deniedModels` list. Claude Code responds by either substituting another model or rejecting the switch.

Substitution happens at startup when `--model`, `ANTHROPIC_MODEL`, or the `model` setting names a restricted model. A notice reports the replacement:

```text
Model "claude-opus-4-8" is restricted by your organization's settings. Using claude-sonnet-4-6 instead.
```

The notice can also arrive mid-session, after an admin uses the console to disable the model a session is running on. Its opening words show the scope: when it starts with the name of a subagent, skill, or command, only that one moves to the replacement and the session retains its model.

Rejection happens when a user types `/model <name>` for a restricted model, and the current model stays in place. A model disabled in the console produces `Model '<name>' is restricted by your organization's settings. Run /model to choose a different model.` A model that managed settings exclude produces `Model '<name>' is not available. Your organization restricts model selection.`

Family aliases follow their own rule. The aliases `opus`, `sonnet`, `haiku`, and `fable` each request a model family rather than its newest version. On the Anthropic API and on Claude Platform on AWS, a restricted alias resolves to the newest version of the family that the organization permits, and the substitution notice names that version. `/model <alias>` is rejected only when the whole family is restricted. Before v2.1.205, the newest version alone decided whether an alias was substituted or rejected, even when an older version was allowed.